**Q: So if a Claude Security scan can't be continued at all, I always walk away with nothing?**

Not always. The Claude Security plugin's continue-scan recipe has an ending called "No way on", reached for example when safeguards stopped an agent. Claude first tells you in its own words why the scan cannot continue. What follows depends on the scan's run directory, `runDir`. If it holds `votes.json`, earlier runs are recorded, so Claude follows the scan recipe's Delivery for that run directory and relays the render's line on the candidates that were left. If `votes.json` is not there, Claude names the report directory and says that it holds no report.